**Question:** Can SPIFFE federation with the Claude API be done purely from the SPIFFE side, or does somebody need rights at Anthropic too?

**Answer:** Somebody needs rights at Anthropic. Setting up Workload Identity Federation (WIF) with SPIFFE requires permission in the Claude Console, for your Anthropic organization, to create three kinds of object:

- service accounts
- federation issuers
- federation rules

The federation issuer is where your trust domain's OIDC discovery URL (or, in `inline` mode, its JSON Web Key Set) gets registered. The federation rule is what matches a workload's SPIFFE ID. The SPIFFE-side work, such as setting `iss` and making JWT-SVIDs (signed JWT workload identities) available, doesn't create these objects, so confirm that whoever does the setup has that Console permission.